**Slow disk, Inference hooks archiver in Python. Will users feel it?**

They will if you write before you answer. On Claude Enterprise, the only plan with Inference hooks, enforcement adds your AI security server's round trip to every governed request. An always-allow archiver should send the verdict first and persist the frame second, which keeps your round trip out of the user's critical path. In a `BaseHTTPRequestHandler`, with `save_frame` as your own storage function:

```python
def do_POST(self):
    frame = self.rfile.read(int(self.headers.get("Content-Length", 0)))
    verdict = b'{"action": "allow"}'
    self.send_response(200)
    self.send_header("Content-Type", "application/json")
    self.send_header("Content-Length", str(len(verdict)))
    self.end_headers()
    self.wfile.write(verdict)  # respond first
    save_frame(frame)          # persist second
```

This handler skips signature verification, so it accepts unsigned requests. Add verification before you enforce.